The 6-hour autonomy limit is one of the ways Claude Managed Agents sessions on Claude Platform on AWS differ from sessions on first-party Claude Managed Agents. A session may run autonomously, meaning without any user events, for up to 6 hours. Past that point it requires reauthentication before it continues. Reauthenticating takes no special call: any user-role event sent to the session does it, and the session can then carry on.